An itinerary is only usable if its suggestions are up to date and its hours account for the real distance between stops. To get both qualities from Claude, the traveler states them outright in the prompt: look up current recommendations on the web, and time each day according to actual distances and movement from morning to evening. Someone planning to walk 8-10 miles daily in Lisbon, for example, would ask Claude for actual walking times.